Ten minutes is the longest estimated duration that the Anthropic TypeScript SDK accepts for a Messages request made without streaming, unless a `timeout` has been configured. The SDK derives the estimate from `max_tokens`, and it crosses the 10-minute mark once that parameter is greater than 21,333. In that case the call is refused locally with an `AnthropicError`. That class is the parent of `APIError`, so an error handler that checks only for `APIError` doesn't match it.

```typescript
const client = new Anthropic();

await client.messages.create({
  max_tokens: 30000, // greater than 21,333: refused
  messages: [{ role: "user", content: "Write a long report" }],
  model: "claude-opus-5-6"
});
```